**Learning about a new version before it goes live**

A reviewer in a Claude Enterprise organization wants notice of a plugin version while it is still waiting, ahead of the moment members receive it. Watching `updated_at` may deliver the news late: the timestamp changes when the waiting version starts being served, and it might stay put when the version is first stored. Diffing an ID across runs works better. In the Plugins API, record `latest_version_id` for each plugin and check whether tonight's value differs from the previous run's.